**A user emailed asking whether our app is linked to their Claude account. How do I trace their Sign in with Claude login to a connection ID?**

Open your app from the OAuth apps page in the Claude Console, using the Admin role, and select the **User events** tab. It shows each sign-in from the last 28 days. A sign-in displays its **Connection ID** if it has one, which identifies the lasting link between your app and that account.

For sign-ins with the `openid` scope, the **Identity** field shows the `sub` value from the user's ID token claims. Match your user's `sub` there and read off the ID. Sign-ins older than 28 days fall outside what the tab shows. The Sign in with Claude feature is in beta.